Sofia, a data engineer, is writing reusable instructions for Claude Code. She also has a YAML layout, a shell check and a few model answers that belong with those instructions, and she needs to know where everything goes and which parts are mandatory.

She is building a custom skill, which lives in its own directory under `.claude/skills/`. The skills reference in the claude-code-setup plugin shows this layout:

```
.claude/skills/
└── my-skill/
    ├── SKILL.md           # Main instructions (required)
    ├── template.yaml      # Template to apply
    ├── scripts/
    │   └── validate.sh    # Script to run
    └── examples/          # Reference examples
```

`SKILL.md` holds the main instructions and is the file marked as required. The rest can be bundled beside it. Sofia's YAML layout serves as the template to apply, her shell check goes into `scripts/` as a script to run, and her model answers go into `examples/` as reference examples.